**Here's one that's been bugging me. "Mother denied prior MI" is negated, it's in the past, and it's about a relative. When clinical-note-extract hits a sentence like that, which one wins?**

None of them has to win. The clinical-note-extract skill in Anthropic's anthropics/healthcare repository records assertion on three independent axes, `presence`, `temporality` and `experiencer`, so each part of the sentence gets its own slot. The skill's assertion-classes reference uses this very example and codes "mother denied prior MI" as:

```
{presence: absent, temporality: historical, experiencer: family_member}
```

"Denied" sets presence to `absent`, "prior" sets temporality to `historical`, and "mother" sets experiencer to `family_member`. Because the axes are independent, the scheme needs no precedence rule and loses no information.